**Which field reveals a timed-out tool call?**

*From someone writing tests:* I want a fixture for the case where my tool answers Claude's script too late. I expected a nonzero exit code. What does the block really look like?

*Answer:* In the documented example for programmatic tool calling on the Claude API (`code_execution_20260120` or later), it's an ordinary result block:

```json
{
  "type": "code_execution_tool_result",
  "tool_use_id": "srvtoolu_abc123",
  "content": {
    "type": "code_execution_result",
    "stdout": "",
    "stderr": "TimeoutError: Calling tool ['query_database'] timed out (no response after 270s).",
    "return_code": 0,
    "content": []
  }
}
```

Here `return_code` is 0 and `stdout` is empty. Only `stderr` carries the `TimeoutError`, and it names the tool that got no answer. A check on the exit code alone would miss this example, so have the test inspect `stderr`.